**Routing by who holds the bucket**

A construction-estimating service has two approved contractors. It keeps the storage bucket for the smaller one, while the larger one insisted on running its own. The developer's router currently has a single destination for both and needs to know whether that is right.

It needs two. With Enterprise Frontier Safeguards (EFS) on Claude Platform, the party holding the bucket determines which workspace carries a request:

| Contractor | Bucket held by | Workspace to use |
| --- | --- | --- |
| Smaller | The estimating service | The workspace with EFS on |
| Larger | The contractor | That contractor's linked workspace |

Both routes carry the `anthropic-user-profile-id` header, set to the ID of the contractor's user profile, the record that Anthropic approved for EFS. A field on each customer record noting who holds the bucket gives the router what it needs to choose.